`gifsicle` is the tool that the claude-desktop-buddy README names for shrinking the GIFs in a character pack, the folder that defines a custom pet for Anthropic's desk pet device. According to the README, the following options typically cut size by 40–60%:

```bash
gifsicle --lossy=80 -O3 --colors 64
```

The reduction helps because the whole character pack folder must fit under 1.8MB.